**Runbook: freeing space in Files API storage**

Use this procedure when an organization approaches the Claude Files API's total of 1 TB. The other limit, 500 MB per file, concerns single uploads, and cleanup does not raise it.

**1. List the files.** In the Python SDK:

```python
files = client.files.list()
print(files)
```

With no beta header, the response is `{ data, next_page }`; send `next_page` as the `page` query parameter to continue. To inspect specific files, pass up to 100 `ids[]` instead. Scripts that use `before_id` or `after_id` were written for the `files-api-2025-04-14` header and its `{ data, has_more, first_id, last_id }` shape, and those cursors produce a 400 error once the header is gone.

**2. Set aside expired entries.** A file whose `expires_at` has passed stays in lists, with readable metadata, for up to 30 days. Compare the timestamp with the current time to identify these. Their content has already been released from the quota; deleting one removes its metadata immediately.

**3. Look for superseded versions.** Files cannot be edited or renamed, so each revision is a fresh upload followed by deleting the earlier file. Where the second step was skipped, old copies remain, because a file persists until it is deleted or reaches its `expires_at`.

**4. Delete with care.**

```python
client.files.delete(file_id)
```

This sends `DELETE /v1/files/{file_id}`, and it cannot be undone. The file becomes inaccessible through the API shortly afterward, although it may persist in Messages API calls that are still active and in their associated tool uses. Deletion itself follows Anthropic's data retention policy.